`ANALYZE` rebuilds the statistics that PostgreSQL plans queries with. Run it after a restored self-hosted Claude Managed Agents database has been renamed to the current database's name. On Kubernetes, connect to `<database>` as `<role>`, the names in your connection string, and run `ANALYZE;`. Warnings about system tables can be ignored there. On Docker Compose, run:

```bash
docker compose exec -T postgres sh -c 'psql -U "$POSTGRES_USER" -d "$POSTGRES_DB" -c ANALYZE'
```